Numbered tags separate one sample dialogue from the next in the Acme Insurance chatbot that Anthropic builds in Python on the Claude API. The numbers go from 1 through 5, and each closing tag repeats its number, as in `</example 1>`. Within a tag, the customer's line starts with `H:` and the assistant's answer starts with `A:`. The whole block begins with the sentence "Here are a few examples of how you can interact with customers:" and is assigned to the constant `EXAMPLES`, shortened below to its first dialogue.

```python
EXAMPLES = """
Here are a few examples of how you can interact with customers:

<example 1>
H: Hi, do you offer commercial insurance for small businesses?

A: Ah! Unfortunately, we don't offer commercial insurance at this time.
However, we do provide a range of personal insurance products including car insurance and electric car insurance.
Would you like to know more about these offerings?
</example 1>
"""
```